Existing projects on Pro and Max were left unchanged when the redesigned Claude Code projects entered beta on September 17, 2026. Anthropic said those projects would stay as they were for the time being and would be upgraded later. It also offered a waitlist for people who wanted earlier access.